**Running the Redis `SessionStore` example**

The Redis reference `SessionStore` example in the Claude Agent SDK's TypeScript repository has three scripts. `npm test` runs mock-backed unit tests and needs no Redis. `npm run test:live` runs the conformance checks against a real Redis server. `npm run demo` performs an end-to-end `query()` plus resume round-trip and requires `ANTHROPIC_API_KEY`. The S3 and Postgres examples follow the same pattern.

```bash
cd examples/session-stores/redis
npm install                # or: bun install
npm test

docker run -d -p 6379:6379 redis:7-alpine
SESSION_STORE_REDIS_URL=redis://localhost:6379/0 npm run test:live
SESSION_STORE_REDIS_URL=redis://localhost:6379/0 npm run demo
```